Usage with no ceiling is the starting state for an invoiced Enterprise organization running Claude in Slack through Claude Tag: charges go to the invoice, and nothing bounds them yet. An organization that wants to limit its financial exposure while piloting can add a monthly cap. That cap is the spend limit, a step that is recommended on invoiced Enterprise plans though not mandatory.